**I'd like to attribute Claude Code spend to specific skills and MCP servers, but the names are hidden in our metrics. Is there a switch for that?**

There is: `OTEL_LOG_TOOL_DETAILS=1`. With it set, Claude Code's cost and token counters, plus the `api_request`, `api_error` and `api_refusal` events, carry the agent, skill, plugin, and MCP server and tool names that they otherwise hide. The flag changes other OpenTelemetry data too. `user_prompt` events include the verbatim `command_name` for custom, plugin and MCP commands. The `claude_code.tool` trace span gains input-derived attributes such as `file_path`, and under detailed beta tracing it carries `tool_input` as well. Since the flag also logs tool arguments that may hold sensitive values, filter or redact them in your backend as needed.